A graduate student converts her plate reader results into a table, and the script finishes without an error but returns nothing. She wants to know why.

She is using `flatten_asm`, the Python function in the flattening guide of the instrument-data-to-allotrope skill (bio-research plugin, `anthropics/knowledge-work-plugins`), which turns hierarchical ASM JSON into a pandas DataFrame. It builds its lookup keys from the `technique` argument:

```python
agg_key = f"{technique}-aggregate-document"
agg_doc = asm_dict.get(agg_key, {})
doc_key = f"{technique}-document"
for doc in agg_doc.get(doc_key, []):
```

Both lookups use `.get()` with empty defaults, so a missing key yields an empty dict or list instead of an error. The student left `technique` at its default, `"cell-counting"`, so the function searched for `cell-counting-aggregate-document`. Her file holds `plate-reader-aggregate-document` with a `plate-reader-document` list inside it, so she needs `flatten_asm(asm, "plate-reader")`.